A script polls the Activity Feed every minute and reports "nothing yet." Its author, who maintains a museum audio-guide writer on Claude Platform, turned on a record of Anthropic staff access half an hour ago and suspects the setup failed.

That record is Access Transparency. It logs access to your data by Anthropic personnel, it is delivered through the Compliance API, and it includes only what Access Transparency covers. Two delays apply. Recording starts within 2 hours after the feature turns on, and each event reaches the Activity Feed within 2 business days of the access it describes. An empty feed after 30 minutes says nothing about whether the setup worked. On Claude Platform, Access Transparency also has no record for data in customer-owned storage, meaning a bucket in your own cloud account, so no events will appear for that data.